Running several graded tasks in the same Claude Managed Agents session means running them in sequence, because two cannot be active together. The client waits for the earlier task's terminal event and then defines the next. It keeps control in the meantime: a `user.message` steers the agent, and a `user.interrupt` leaves the evaluation under way marked `interrupted`. Each task in such a chain is an outcome, begun with its own `user.define_outcome` event.